A contractor scripted the Windows registry settings for Claude Desktop at a small law office, choosing whichever value type seemed natural for each one: a multi-line type for lists, an expandable string for a path. The office manager's IT person now wants to find out which entries are wrong without guessing.

Claude Desktop's policy values have to be written in the registry value types that the app reads, and the app points out several mistakes itself. Its log, and `managed-config.txt` in the diagnostic report, warn of each configuration key written as `REG_QWORD`, `REG_MULTI_SZ`, or `REG_BINARY`. She reads those warnings and rewrites the keys they name. She also searches the script for `REG_EXPAND_SZ`, which is a type to avoid: a single value of it under `HKLM\SOFTWARE\Policies\Claude` disables user policy in `HKCU` without supplying any configuration.